**I've got a Gong access key. Is that enough to connect Gong to Claude Tag, like a single bearer token?**

The key alone won't do it. The Gong connector in Claude Tag uses the HTTP Basic credential type, and it needs two values from Gong: the access key and the access key secret. Both are required. A Gong technical admin generates the pair together. In the Claude Tag connect form for Gong, the key goes into **Claude's access key** and the secret goes into **Claude's access key secret**. If you only saved the key, ask your Gong technical admin for the matching secret before you start the form.